# Worked Example: Sorting Groups by How They Were Created

An administrator wants to know which groups were created in which way. The Claude API answers this through List Compliance Groups, where each group has a `source_type` field that reads either `direct` or `scim`.

The endpoint's query parameters, all optional, are `limit`, `name_prefix` and `page`. None of the three selects on `source_type`, so the administrator fetches the groups and reads that field on the client side, here with curl and `jq`.

The first request authenticates with a compliance API key sent as a Bearer token and saves the response:

```bash
curl https://api.anthropic.com/v1/compliance/groups \
    -H 'anthropic-version: 2026-10-21' \
    -H "Authorization: Bearer $ANTHROPIC_COMPLIANCE_API_KEY" > page1.json

jq -r '.data[] | "\(.source_type)\t\(.name)"' page1.json
```

For a group named `Engineering Team` whose `source_type` is `scim`, the output line shows `scim` followed by that name.

Suppose `page1.json` has `has_more` set to true. The administrator copies the pagination token out of `next_page` and supplies it as `page`:

```bash
TOKEN=$(jq -r '.next_page' page1.json)

curl -G https://api.anthropic.com/v1/compliance/groups \
    --data-urlencode "page=$TOKEN" \
    -H 'anthropic-version: 2026-10-21' \
    -H "Authorization: Bearer $ANTHROPIC_COMPLIANCE_API_KEY" > page2.json
```

The script moves the token from one request to the next without examining it. A value such as `cGFnZV90b2tlbl9leGFtcGxlXzE3MzQ1Njc4OTA=` is opaque: clients should not try to parse or interpret its contents, because the format may change without notice. Running the same `jq` filter on `page2.json` continues the listing.